At a company that makes a language-tutoring app, the IT lead keeps a spreadsheet of everyone who has access to the firm's Anthropic organization. The sheet drifts out of date whenever a contractor leaves, and he would rather have a script read the real roster.

Claude Platform's Admin API manages organization members at `/v1/organizations/users`. In the Python SDK, from the August 26, 2026 releases on, `client.beta.organization.users` has three methods: `list`, `update` and `remove`. The script reads the roster with `list`:

```python
for user in client.beta.organization.users.list(limit=10):
    print(user)
```

The Python iterator fetches further pages by itself, so `limit=10` is the page size and not a total. When a contractor departs, `remove` takes that member out, and `update` changes an existing member. The `ant` CLI equivalents are `ant beta:organization:users list`, `ant beta:organization:users update` and `ant beta:organization:users remove`.